**Q: My loop breaks on the first `session.status_idle`. Is that still how to detect the end of a turn with async tools in Claude Managed Agents?**

Not on every idle. An idle whose `stop_reason.type` is `"requires_action"` doesn't end the turn, so keep reading. The turn is over at an idle with any other stop reason, or at `session.status_terminated`. Check `stop_details` on the idle event too: when present, it signals an early stop such as a refusal, and `stop_details.type` gives its type. In Python:

```python
def turn_is_over(event) -> bool:
    if event.type == "session.status_idle":
        if event.stop_details:
            print(f"Stopped early: {event.stop_details.type}")
        return event.stop_reason.type != "requires_action"
    return event.type == "session.status_terminated"
```